A Python agent whose commit rules replace Claude Code's should drop the built-in git instructions, the `Co-Authored-By` trailer and the pull request footer. The settings that do so are written as one JSON string, so the boolean is lowercase `false`. With the Python Claude Agent SDK, that string, the preset prompt with appended rules and the tool permission all go to `ClaudeAgentOptions`:

```python
ClaudeAgentOptions(
    system_prompt={
        "type": "preset",
        "preset": "claude_code",
        "append": "Write commit messages as: <ticket id>: <summary>. Add no trailers.",
    },
    settings='{"includeGitInstructions": false, "attribution": {"commit": "", "pr": ""}}',
    allowed_tools=["Bash(git commit *)"],
)
```